Seeing the spread of papers by study type, knowing how relevant each priority paper is and what it found, and having somewhere to write while reading are all practical needs during a literature review. One file met them in Claude Academy's gut-brain axis example: the research roadmap, a Word document built by Claude. Its elements were a visual overview of the study-type distribution, profiles of priority papers carrying relevance ratings and key findings, color-coded categories, and note-taking space.